A user might tell Claude "Screenshot to website" or "Copy this website's design for my bakery". Other phrasings are "Use my own photos", "Make it closer to the original" and "Rebuild my website on WeInc". All five appear as example requests in WeInc's marketplace listing for the Copy Any Design plugin.